**One number says a Claude tier is too expensive. Is that enough?**

It is not. A single projected cost may sit far from what the eval run actually bills, since measured projections have erred by roughly 2× on the optimistic side and 2.8× on the pessimistic side. A tier whose estimate lands above the bar could therefore still fall below it in practice. For this reason the cost-plausibility screen, which picks Claude tiers for a model × effort grid, refuses to treat a bare point estimate as proof that a tier is out of reach.